**On-call handoff: one idle Claude Managed Agents session, checked from the CLI**

*Context.* Our invoice-matching agent runs on Claude Managed Agents (beta) with a self-hosted sandbox. At 18:40 the `session.status_idled` webhook arrived for one of its sessions. That webhook fires for every idle reason, so it did not tell me the cause.

*What I ran.* I listed the session's events from the CLI with these flags, which return only the latest idle event:

```
--type session.status_idle --order desc --max-items 1
```

My first attempt used the webhook's name as the filter, which was a mistake. The event name is `session.status_idle`, with no "d" at the end.

*What came back.* `stop_reason.type` was `requires_action`, meaning that the session was waiting on us. `stop_reason.event_ids` held one ID, which belonged to an `agent.tool_use` event.

*Where it stands.* With a self-hosted sandbox, an `agent.tool_use` event can be waiting for our sandbox to return the tool's result. Please check the sandbox for that call first.

*If you repeat the lookup from another client.* The parameters are `types`, `order`, and `limit`. The CLI spells them `--type`, `--order`, and `--max-items`. In curl the type filter is `types[]`. C# and Go capitalize all three: `Types`, `Order`, `Limit`.

*Before clearing anything on the sandbox host.* The copies of tool inputs and outputs on our own infrastructure are ours to keep or remove. Leave them in place until this session is sorted out.